**Connect GitHub and private marketplaces in Claude Desktop on 3P**

**Connect GitHub** lets a user of Claude Desktop on third-party (3P), version 20.24353.0 or later, add a plugin marketplace from a private repository even when `allowedEgressHosts` leaves the server out. It works if the administrator set up the local GitHub connector for github.com or for the organization's GitHub Enterprise server, and the repository is on that server. A public repository on github.com still needs the `allowedEgressHosts` entry, as does a repository opened with an access token. Setting `userPluginMarketplacesEnabled` to `false` keeps users from adding marketplaces this way.